Which months count as year to date ("YTD") depends on when a company's financial year ends. The Xero quarterly path in the tax-season-organizer skill, from Anthropic's small-business plugin, was designed around a US organisation with a calendar year. For a non-calendar year end, the skill asks Claude to settle the date range a single time and to state the basis of the tax estimate. The Xero tool that supplies the year end is `get_organisation_financial_year`.